A fund manager who wants to look up capital accounts, distributions and documents across every vehicle of a fund can do it by writing a prompt, and has to authenticate only one time. That is how AngelList's Claude marketplace listing describes access through AngelList MCP, the Model Context Protocol product on which the AngelList plugin for Claude is built.